A database administrator paged at night squints at a graph a colleague posted in Slack. The text is fuzzy, two labels sit on top of each other, and the right edge is cut off.

Charts from Claude are meant to avoid these faults under the charts reference of claude-tag-oncall, Anthropic's oncall plugin for @Claude Tag. Every chart must be saved at 200 dpi (dots per inch) or more, because the common 100 dpi default is blurry in Slack.

Resolution is only half of the rule. The reference also tells Claude to open the saved PNG and look at it before posting, checking three things: nothing is clipped, no labels overlap, and the takeaway is visible at Slack preview size. The last check matters to someone like the administrator, who should be able to get the finding from the preview in the thread.